**I want to give an analyst read-only access to Claude Platform on AWS. Will they just see names and metadata, or the actual content too?**

They will see the content. `AnthropicReadOnlyAccess` includes the `Get*` and `List*` wildcards, as do `AnthropicInferenceAccess` and `AnthropicLimitedAccess`, and those wildcards open all content in every workspace for reading:

- file contents
- skill contents
- batch results
- session conversation history
- memory store contents

Several `Get` actions cover both metadata and payload. `GetFile` authorizes downloading file bytes, and `GetBatchInference` authorizes downloading batch results. To show the analyst less, use a custom policy that lists only the required actions.